**Handoff note: finishing the ZDR retention settings in our Amazon Bedrock account**

Context for whoever picks this up: this AWS account is opted in to offer zero data retention (ZDR) on Claude models to eligible end customers. What remains is the retention mode, which has to become `none` so that Amazon Bedrock blocks any model that would store requests or responses.

**Already confirmed**

- This account has ZDR. Never run these changes in an account that doesn't.
- Neither the account nor its projects serve Claude Fable. If that changes, stop and contact the Anthropic account team, because `none` can block that model.
- Nothing here is set up for Enterprise Frontier Safeguards, which would mean asking the account team first.
- The model check on `bedrock-mantle` found all our models, and each `allowed_modes` list includes `none`. That value is what tells us the account can use a model with ZDR.

**Still to do, in every AWS region we use**

1. Read the `bedrock-runtime` mode and paste it into the ticket:

   ```bash
   aws bedrock get-account-data-retention --region us-east-1
   ```

2. Change it:

   ```bash
   aws bedrock put-account-data-retention --mode none --region us-east-1
   ```

3. Handle `bedrock-mantle` separately, as the command above doesn't set it. Use the request under "Set account-wide data retention in a specific Region" in AWS's data retention guide, with the mode `none`.

4. Go through our `bedrock-mantle` projects. Where a project carries a mode of its own, that mode wins over the account's, so each such project needs the change as well.

Closing the ticket after item 2 or 3 would leave part of the setup unfinished.